**Preventing sessions from getting credentials that work elsewhere**

Cloud credentials that stay valid outside the proxy are one of the things a session could obtain when its calls run as the cloud identity of the self-hosted Agent Proxy for Claude Code. When you write the host list for such an entry, leave out identity services, with STS and IAM as examples, and leave out AWS CloudFormation too. That list is the `allowed_hosts` field of the `aws_credentials` or `gcp_access_token` entry. Best-effort blocking through `SELF_HOSTED_AGENT_PROXY_BLOCK_DANGEROUS_CLOUD_CALLS` is no reason to add those hosts back.